With his defense approaching, a graduate student has a finished dataset with clear patterns, none of which speak to the hypothesis in his proposal. He does not know what the final chapter should claim.

Strategy 3 of the Problem Inversion Strategies reference, found in the scientific-problem-selection skill of Anthropic's Bio-Research plugin, fits his situation. Answer Seeking Question is for end-of-project challenges of interpretation, framing or application. It starts from the recognition that the researcher did get an answer, only not to the original question, and it asks what question the data does answer.

The required mindset shift runs from "This doesn't answer my question," which the reference marks as wrong, to "What interesting question does this answer?" The student's job is to work backward from his findings to the question they resolve.